**Q: So I finish the Description and Discernment lesson with a pile of descriptions and standards. Do they get used for anything later in the course?**

They do. In Claude Academy's "AI Fluency for Creative Work" course, you leave the Description and Discernment lesson with two things: a described practice and explicit standards for evaluating work. Together they form a toolkit, and the following lesson points that toolkit at an actual decision about one real piece of work. For that piece, you decide whether AI belongs, where it belongs, and what responsibilities follow. The decision concerns a single real project, and your descriptions and standards are what you bring to it.